**`PostToolUse` with `Edit|Write`: Prettier on every edit in Claude Code**

A `PostToolUse` hook with the matcher `Edit|Write` runs a shell command only after Claude Code's file-editing tools. Placed in `.claude/settings.json` in the project root, the hook below pulls the edited file's path out with `jq` and hands it to Prettier. Install `jq` first: `brew install jq` on macOS, or `apt-get install jq` on Debian and Ubuntu.

```json
{
  "hooks": {
    "PostToolUse": [
      {
        "matcher": "Edit|Write",
        "hooks": [
          {
            "type": "command",
            "command": "f=$(jq -r '.tool_input.file_path') && npx prettier --write --ignore-unknown \"$f\""
          }
        ]
      }
    ]
  }
}
```